A PDF, an image, a spreadsheet, a document or pasted text that someone attaches to a claude.ai message is visible to a Claude Enterprise organization through the Compliance API, in the form claude.ai stored it. Files that Claude handed to the user from a session in the cloud can be listed in the same place, on the assistant message. That place is the `files` array of each message returned by Get chat messages.